Whether a freshly drafted demand letter is material is judged, in Anthropic's litigation-legal plugin from the claude-for-legal repository, by a heuristic drawn from a house file: `~/.claude/plugins/config/claude-for-legal/litigation-legal/CLAUDE.md`. The assessment takes place after the letter has been drafted, and it is accompanied by an offer to create a matter, meaning a portfolio-tracked entry for the demand. Both the materiality assessment and the offer are the work of the plugin's `demand-draft` command.